Where the code runs is what separates the two self-built alternatives to Anthropic's managed programmatic tool calling on Claude Platform. From Claude's side nothing differs: it receives a code execution tool along with a description of the functions it may use, and it sends code to that tool. If the application executes that code locally, where the functions are defined and outside any sandbox, the approach is client-side direct execution. If a restricted sandboxed container executes it, the approach is self-managed sandboxed execution.